After years of working with one organism, a developmental biologist knows its anatomy and handling thoroughly but has no single question she feels bound to. She wonders whether that is enough to anchor a project. The Parameter Fixation Strategy reference in Anthropic's bio-research plugin describes her case as fixing the system, where the system is the organism, tissue or cell type under study.

According to the reference, this choice is good for an expert in that organism, tissue or cell type. The question and the tool float, which means they stay open to change, and that enables asking multiple questions and trying various tools. Its example reads: "I study *Drosophila* neural development; I'll let the specific questions and methods emerge".

To apply it, she commits to her organism and treats candidate questions and methods as options she can swap.